**Where a selectively shared Claude project goes when its sharer is removed**

Suppose a member of a Claude Team or Enterprise organization shared a project with two named colleagues, not with the whole organization, and was later removed. Those two colleagues can still find the project after the removal. For a project shared with specific users only, the place for those users to look is the "Shared with me" tab.